# Code review: setting Claude project tags through the Admin API

A finance engineer at an organization on a Claude Enterprise plan wrote a sync job that assigns cost codes to Claude projects. It uses project tags, a beta feature that labels projects so that spend can be reported by code. The job holds a key with the `read:project_tags` and `write:project_tags` scopes and sends this beta Admin API request for each project:

```
POST /v1/organizations/apps/projects/claude_proj_.../tags
Header: anthropic-beta: ce-project-tags-2026-10-09
Body: {"tags": {"cost_code": "CC-1042"}}
```

**Comment 1: validate codes in the job.** The draft assumes that Claude confirms each code is real. It doesn't. A predefined list narrows what users can pick, but no value is looked up in the organization's finance systems. Any such check has to live in the sync job.

**Comment 2: loosen one filter and add another.** The job strips spaces and commas from values, which is unnecessary because both are allowed. It should instead enforce the 256-character maximum and handle rejection of values built on invisible characters, such as combined emoji or some Persian or Sinhala words.

**Comment 3: "Required" doesn't protect against this key.** A required tag's value can be changed but not removed on the web. The Admin API can still remove it, so the job shouldn't count on that setting as a safeguard.

**Comment 4: skip projects on the new version.** The Admin API can't yet tag projects on the new version of projects (beta). Only each project's creator can tag them, and organizations that require trusted devices can't tag them yet at all.